The handler of an event inbox is the component, usually an HTTP endpoint, that writes incoming events to an always-on agent's durable event list. Anthropic's guide "Building always-on agents" advises that it acknowledge events quickly, because some event sources, such as webhook providers, treat slow responses as failures. The handler can still run lightweight checks. Any deeper verification, such as checking for prompt injection, should be done during the run, the period in which the agent works on the event.